Moments after Lucia, a product designer, asked Claude Code to walk through her team's Electron app, her chat client and music player vanished from the screen. Only the app under test and her terminal remained, and she worried that she would have to bring everything back herself.

This is normal for computer use in the Claude Code CLI, the feature through which Claude clicks and types in macOS apps (Pro, Max and Ultra plans; public beta on Team and Enterprise). When Claude has full control of the screen, other visible apps are hidden so that Claude interacts only with the apps Lucia approved. Her terminal window stays visible, which lets her follow the session as it runs.

She doesn't need to do anything to get her windows back. The hidden apps are restored automatically when Claude finishes the turn.